**The `respond` route and the compliance read routes log differently**

`POST /v1/compliance/review/cases/{id}/respond`, the Safety Cases API route that answers and closes a case, is recorded by Google Cloud in Admin Activity audit logs. The four compliance read routes on Claude Models on Google Cloud (Anthropic managed), which get and list cases, list notices and get review items, are recorded in Data Access logs. Data Access logging is off by default, so those reads are captured only once it has been turned on.